**"working folder not found"**

`Session failed: working folder not found:` followed by a quoted path appears in the terminal running `claude remote-control`, the Claude Code server that serves local sessions to claude.ai/code and the Claude mobile app. A session couldn't start because no folder exists at that path. If the server is still running, either restore the folder and start the session again, or stop the server. If it has already exited, run `claude remote-control` again from a folder that exists.